Dozens of people have commented "same here" on a bug in a Model Context Protocol (MCP) SDK. Connections open, messages flow, and tools, resources and prompts all work, yet the defect is serious and hits a large share of users. Rafael, triaging it, wonders whether the crowd of complaints makes it top priority.

In the priority scheme that MCP SDK repositories must use, `P1` marks a significant bug affecting many users, and that describes this report. The top label, `P0`, is kept for security vulnerabilities with a CVSS severity score of 7.0 or higher and for failures that prevent basic MCP operations, and neither applies here. Priority labels are applied only to actionable issues; this one comes with clear steps, so Rafael labels it `P1`.